**Intapp Celeste connector: tools without the "dc_" prefix**

The Intapp Celeste connector for Claude includes a group of tools whose names start with `dc_`, but its Claude Marketplace listing also shows seven tools outside that group. They come at the end of the tool list:

```
search_companies
get_company_by_intapp_id
search
get_contents
find_similar
answer
research
```

Together with the ten `dc_` tools, these seven bring the connector's total to 17.